**MacOS-MCP: which system APIs does it use to control the UI?**

Two are named in its Claude marketplace listing: the macOS Accessibility API and the Quartz event system. MacOS-MCP, a lightweight MCP server that connects AI agents to macOS, goes through them to interact with applications, windows and UI elements. The listing presents this as a key feature under the heading "Native macOS Integration." One related condition appears among the minimum requirements: the terminal or application that runs the MCP server must have been granted Accessibility permissions on the Mac.